Two subagents sit `idle`, one has `terminated`, one is `rescheduling`, and a fifth is still `running`. For this Claude Managed Agents (beta) multiagent session, the status reported at the session level is `running`, because a single running thread is sufficient. Those four words are the full set of states that an individual thread, one agent's isolated event stream, can report. The field that aggregates them across the whole session is `session.status`.